Claude Whiteboards (beta) suits the stage of work before you know what the final version should be. Typical uses of this shared board include planning a launch, laying out the options for a decision, and running a retro. After the structure is settled, Claude can convert the board into a doc or a deck. A request such as "Turn this board into a project plan" starts that conversion.